Explaining your research to Claude again and again, keeping up with new papers and judging whether a new model is an improvement are three recurring chores for a life scientist. A workspace that already holds your research removes the first. The second is handled by an agent that looks for new papers in your field and sends a weekly report. For the third, a benchmark of five tasks reveals whether the new model does your work better. Learners build all three in Claude Academy's AI Fluency for Scientists (beta).